**Removing a skill from the shell with an Anthropic API key**

Someone who has an API key in `ANTHROPIC_API_KEY` and a skill's ID in `SKILL_ID` can remove that skill with a single command:

```bash
curl https://api.anthropic.com/v1/skills/$SKILL_ID -X DELETE \
    -H 'anthropic-version: 2026-10-21' \
    -H "Authorization: Bearer $ANTHROPIC_API_KEY"
```

The key travels after the word `Bearer` in the `Authorization` header, and the ID forms the last part of the URL. This request calls Delete Skill, a beta endpoint of the Claude API.